**Q: Our back end has to create user profiles and unlink customers for Linked billing, so I assumed its federation rule needs admin scope. Correct?**

No, the default scope is the right one. The federation rule lets your back end call the Claude API as the operator service account, the account that bills your linked customers. Leave that rule on `workspace:developer`, its default. Your back end needs this scope to create user profiles, to check whether a customer is linked, and to unlink customers. Don't add `org:admin` to the rule: that scope covers the whole Admin API. This applies to Linked billing, which is in beta on the Claude API and lets customers pay for Claude usage through their own Claude organization.